An outdated app can keep you from holding a spoken conversation with Claude on a phone, and the fix is to update and retry. The update calls for iOS 18 or later in the case of Claude for iOS, and Android 8.0 or later in the case of Claude for Android. On a device where your organization controls the app, the IT team is the one to ask for the update. A recent app version is a requirement for voice mode on Claude Mobile.